**Worked example: one day with Claude Cowork**

Anthropic's guide "Claude for the legal industry" sketches a single working day to show how legal and administrative work can share one tool, Claude Cowork.

In the morning, Cowork redlines an NDA (nondisclosure agreement). Contracts are familiar ground for generative AI in legal departments. The 2026 FTI Consulting / Relativity General Counsel Report put contract clause identification at 63% among their top generative AI use cases, behind summarization at 83% and ahead of transcription at 53%.

In the afternoon, the same tool clears an inbox and preps tomorrow's deposition. Anthropic says businesses already use Claude for day-to-day knowledge work beyond pure legal work, including triaging email, prepping for meetings, drafting status updates and other administrative tasks. It characterizes this work as multi-app, multi-step overhead and calls Cowork well suited to it.

The guide also explains how Claude connects to the systems that legal work runs on. It names three building blocks, and each answers a practical question a team might ask when setting up.

1. How does matter data reach Claude? MCP (Model Context Protocol) connectors bring it in.
2. Where do the common workflows come from? Practice-area plugins bundle the ones lawyers run most often.
3. What if the team has its own way of working? An open-source ecosystem lets in-house teams and firms extend Claude to match how they practice.